During code review at a language-school startup, one engineer proposes deleting the lesson planner's hand-built tool loop. Another asks what that would change for users and what it would actually save.

Anthropic's calendar-agent tutorial gives a direct comparison in Python on `claude-opus-5-6`. It solves one task twice: check Monday, March 30, 2026, then schedule a one-hour planning session that avoids conflicts. The first version uses a manual `while` loop with two tools. The second uses the tool runner, `client.beta.messages.tool_runner()`, the SDK abstraction in the beta messages namespace that runs the loop internally.

The expected output is identical: an existing 2pm to 3pm meeting is found, and the session lands at 10am to 11am. The code is what differs. The tool runner version has roughly half the lines and no manual loop, and each tool's schema lives beside its implementation, derived by `@beta_tool` from the function signature.